**Worked Example: An Engineer Checks Tasks Against Litmus MCP**

Suppose an engineer has a Litmus Edge deployment and uses Claude Desktop. She is considering Litmus MCP, the Claude marketplace plugin that connects Claude to Litmus Edge industrial devices, and she compares her tasks with what its listing says the plugin lets Claude do.

| Her task | Capability named in the listing |
|---|---|
| Look through the devices and their tags | Browse DeviceHub devices and tags |
| See current process values | Read real-time process data |
| Review earlier process values | Read historical process data |
| Work on Digital Twins | Manage Digital Twins |
| Check the state of the system | Inspect system health |

Each task matches a listed capability. The listing adds one more, which is that Claude can reach the full Litmus SDK surface.

She next works out what she has to run. The extension bridges Claude Desktop to a Litmus MCP Server, and that server is one she runs on her own network. The listing directs her to https://github.com/litmusautomation/litmus-mcp-server for it.

Her last question is how the plugin handles her credentials. By the listing's account, the operating system keychain stores them, and they are sent only to the Litmus MCP Server on her network.